Given the JSON `{"owners": 1, "name": null}`, an Anthropic Go SDK response struct with `Name`, `Owners` and `Age` ends up with one valid property and two invalid ones. The name was sent as `null` and the age wasn't sent at all, yet `.Valid()` is false for each. Only the raw text distinguishes the two: `"null"` versus an empty string, available as the values `respjson.Null` and `respjson.Omitted`.

```go
res.JSON.Name.Valid()         // false
res.JSON.Age.Valid()          // false
res.JSON.Name.Raw() == "null" // true, same as respjson.Null
res.JSON.Age.Raw() == ""      // true, same as respjson.Omitted
res.JSON.Owners.Raw()         // "1", and Valid() is true
```